Python SDK code that lists Slack workspaces for Claude Tag (Claude as a Slack teammate) contains no explicit beta value:

```python
client = anthropic.Anthropic()

workspaces = client.beta.organization.claude_tag.slack_workspaces.list()
```

It works because the SDK supplies the beta header on its own, as does the `ant` CLI. Any other client has to include it in each request. The required value for the Claude Tag API, a Claude Enterprise-only beta, is `experimental-claude-tag-2026-10-21`.